An engineer at a game studio is wiring up alert emails for playtesting agents. He has the mail relay's details in front of him and has started typing them all into `.env`, unsure where they belong.

The studio runs self-hosted Claude Managed Agents, whose risk detection feature sends alerts through an SMTP server. On Docker Compose and on Kubernetes, every email setting except the password belongs in the server's settings file:

```yaml
mail:
  host: smtp.example.com
  from: cma-server@example.com
  recipients:
    - alerts@example.com
  username: mailer
console:
  url: https://cma.example.com
```

Only the password lives in the environment, as `CMA_MAIL__PASSWORD`. If the file has a `console` section already, he adds `url` to it, since two `console` sections stop the server from starting. On Kubernetes these settings go under `config` in the existing `server` block. A server restart follows the change.